A grant writer at a nonprofit has already linked her documents and email to her Claude account. A colleague asks a question in team chat, and answering it well needs a detail from one of those emails plus a quick look online. She would rather not leave the chat window. Claude in Slack, the version of Claude that Anthropic introduced for Slack workspaces on October 1, 2025, suits this case. According to Anthropic, it offers all the capabilities a user already has in Claude: web search, document analysis and existing connections. Claude can therefore pull context from her docs, her emails and any other tool she has connected, right in Slack. She asks Claude from within Slack, and it can draw on the connected email and a web search to help her respond.